A brewery limits Claude access to approved network addresses. Its developer assumes that this rule is only about people signing in, so she plans to install the link to the fermentation-tank tools without telling the administrator.

That plan will fail if the addresses are not approved. A Claude IP allowlist applies to both kinds of token that an MCP tunnel in Claude Enterprise uses: connect tokens and setup tokens. Anthropic checks the address at two moments. The first is when setup runs, and the second is when a tunnel client connects.

Before installing, she asks an Owner or Primary Owner to add the egress address of each cluster, host, or forward proxy involved. A missing address makes setup fail with 403 at the first check, or makes the tunnel client log `HTTP 403 Forbidden` at the second.